"Hours, not headcount" is how one firm summed up the math of the advice business: an advisor has a finite number of hours, and most were going to prep and paperwork. The firm said Claude for Financial Advisors can advance that busy work across its existing systems while an advisor remains involved in whatever reaches a client, and it stated that none of its people would be replaced by a chatbot. These views come from Ritholtz, quoted in Anthropic's announcement of the product.